# Console or Admin API: choosing how to change a Claude Desktop configuration

A Claude Desktop deployment has one configuration and two ways to reach it. You can edit it in the Enterprise Admin Console, or handle it as a single JSON document through the Admin API at `https://api.anthropic.com/v1/organizations/desktop_config`.

**You want the configuration in version control or applied by a pipeline.** Choose the Admin API. It reads and replaces the whole configuration as one document, which suits a repository.

**You want the most checking before a change is stored.** The console is stronger here. Both paths go through identical server checks, but the console verifies more before it saves. A write through the API can store a connection that users' apps are unable to use. If you change connection settings by API, put everything the provider requires into the `config` field, and don't leave out how users authenticate.

**You care how the change reaches users.** This doesn't separate the two options, because users' apps pick up an API write in the same way as a console save.

**You want owners to see sensitive API writes.** Owners get an email alert when a write alters where users' apps connect or sign in, what can run on their devices, or the `status` field. The email identifies the key by its ID, which has the form `apikey_…`.

**You need to turn a disabled configuration back on.** Either path works. Through the API, write `status` as `active`. In the settings, open **Organization settings > Desktop 3P > Connection** and click **Turn on** in the banner. Users who clicked **Restart** in the app while the configuration was disabled have to sign in again.